**Worked example: an incident triage agent built on Zendesk custom agents**

Zendesk custom agents are Claude-powered AI agents that Zendesk customers create for their own service work. Anthropic's Zendesk case study uses incident triage to illustrate what one does.

**Setting it up.** The customer describes the job in plain-English instructions. A few clicks then link the agent to Zendesk actions and outside tools like Jira and Google Drive. The customer also decides which actions the agent is allowed to take. Setup takes about 30 minutes, according to the case study, where comparable work used to take months of engineering.

**During the incident.** Many similar tickets arrive at once, and the agent responds:

1. It notices the cluster of similar tickets.
2. It files a Jira issue.
3. It posts in Slack so that engineers know.
4. It tells the affected customers that the problem is being worked on.

**After the fix ships.** The agent closes all the related tickets and adds a note explaining what went wrong.

**Behind the scenes.** Zendesk chose Claude Sonnet 4.6 for custom agents and, at the time of the case study, was building a router to send each task to the right place. A simple request, like working out what a customer is asking for, takes one call to Sonnet. A harder one goes through a longer process in which the agent plans its steps before acting. After each run, the agent reviews its own work and saves what it learned as a skill that it can use next time.

**Checking the agent.** Zendesk was also shipping ways to watch and test agents, including a log of every tool call, simulated conversations and A/B testing.